The `self` entry, written `{"type": "self"}` in `subagents.predefined_agents`, puts the coordinator on its own roster in Claude Managed Agents multiagent sessions (beta). The roster is the list of agents the coordinator can spawn. When the coordinator reads that list, this entry appears under the coordinator's own name. A related naming rule applies to the whole roster: do not give any agent the name `self`.